**Briefing: Video Editor AI in the Claude marketplace**

Video Editor AI is a plugin listed in the Claude marketplace, where its page carries an "Add to Claude" link. The listing calls it a "clip editing studio". According to that description, the plugin works on a video taken from the user's MegaScenes library. It trims and edits that video with cuts, transitions and effects, and the result is saved as a finished MP4, which is a video file. The listing also makes one statement about how that file is produced: "No generative media model in the initial renderer." The statement is limited to the initial renderer.

Three items are named as included in the plugin:

- **Video Editor AI Megascenes** connects to megascenes.com.
- **library-video-edit** is a skill, meaning an instruction that tells Claude when to act and what to do.
- **library-video-edit-megascenes** is a second skill.

The two skills have different names, but their descriptions in the listing match word for word. Each one reads: "Use when the person wants an edited MP4 from your own video: create the finished file with MegaScenes and give them its file link."

That sentence sets one condition and two actions. The condition is a person who wants an edited MP4 made from their own video. The first action is to produce the finished file with MegaScenes, and the second is to hand the person the link to that file.